**Feature spec: an "Extend this task" button for an in-app Claude agent**

*User story.* A user watching a documentation-rewrite agent wants to add several more chapters without starting over.

*Platform.* The agent calls Claude Opus 5.6 through the Messages API with a task budget, the beta advisory token allowance for an agentic loop (header `task-budgets-2026-03-13`). The mechanism below does not carry over to Claude Code, Cowork or Claude Managed Agents, none of which offer task budgets. A Managed Agents version would cap spend with session budgets.

*Behavior.* Pressing the button makes the next request carry a new budget in its top-level `output_config`. In Python:

```python
output_config = {
    "effort": "high",
    "task_budget": {"type": "tokens", "total": 200000},
}
```

| SDK | Field | Parent |
| --- | --- | --- |
| Python | `task_budget` | `output_config` |
| Java, PHP | `taskBudget` | `outputConfig` |
| C#, Go | `TaskBudget` | `OutputConfig` |

*Sizing requirement.* The new total must fit the enlarged job. Faced with a clearly inadequate budget, such as 20,000 tokens for a multihour agentic coding task, Claude Opus 5.6 might refuse to begin, narrow the scope aggressively, or halt with partial output. Support staff who see these reports after an extension should have the budget raised before anyone examines other parameters.

*Caching impact.* The budget belongs to the rendered prompt, so a new value will not match prompt cache entries created under the old one. The product accepts this whenever the button is pressed. Separately, the countdown marker that Claude reads is added by the server on every request and does not match from one request to the next. The client never constructs it.

*Out of scope.* The client does not alter the budget automatically between button presses.